Plan-included Claude API credits come in these monthly amounts:

| Claude plan | Monthly credit |
| --- | --- |
| Max | $100 USD |
| Ultra | $200 USD |
| Team, Standard seat | $20 USD per seat |
| Team, Premium seat | $100 USD per seat |

Team credits are pooled across all seats into one balance, and that balance is capped at $500 USD a month. The discounted Team plans, Nonprofit and Scientists, receive the same per-seat amounts as a regular Team plan.